In a volunteer-run book club app, built in React Native, most members simply attend the monthly video discussion, while one organizer opens it. The developer, Aiko, wonders whether both kinds of people should go through the same call in her code.

They use different calls in the "React Native Meeting Embed" flow of the Zoom plugin for Claude, a partner-built plugin in the GitHub repository anthropics/knowledge-work-plugins. An attendee enters a Zoom meeting through `joinMeeting`. A host begins one through `startMeeting`, which uses a token called a ZAK.

Aiko's app branches on role after it has initialized the Zoom Meeting SDK with `initSDK`. Members get `joinMeeting`, and the organizer gets `startMeeting` together with the ZAK. The guide assigns backend handling of the ZAK to the plugin's `zoom-oauth` skill, so that skill covers the token side of the organizer's path.